Even the cheapest run in one group, at $4.12 USD, cost several times the priciest run in the other, at $0.61 USD. The groups spanned $4.12 to $4.47 USD and $0.55 to $0.61 USD, with means of $4.24 USD and $0.59 USD over three runs each. Anthropic got these numbers on August 18, 2026, from Claude Sonnet 5 triaging 20 issues with the 5-minute cache. The expensive group opened its system prompt with a 25-token status line; the cheap group put that line after the last cache breakpoint, closing the newest user turn.